**`ComponentInstance`**

`ComponentInstance` is the TypeScript interface describing one render of a custom component in the UI state and components design of the claude-agent-sdk-demos email agent. All three of its fields are strings. `instanceId` is a unique ID for the render, `componentId` is the ID of the component template, and `stateId` selects the UI state instance to bind to.

```typescript
interface ComponentInstance {
  instanceId: string; // Unique ID for this render
  componentId: string; // Component template ID
  stateId: string; // Which UI state instance to bind to
}
```